**Question:** Some Access Transparency records in our feed have no `user_profile_id`. How do I attribute them to a customer?

**Answer:** Fall back to the message ID. For a platform serving customers with Enterprise Frontier Safeguards, attribution of a record from the Compliance API Activity Feed goes in this order:

1. Read the record's `user_profile_id`. If it's present, it identifies the customer.
2. If it's missing, take `resource_details.id`, which is the message ID, and match it against your platform's log of message IDs.
3. If the record has neither field, it doesn't name a customer.

Step 2 depends on your own log, which maps each message ID to the customer it was sent for.